**srt Java proxy agent: precedence and side effects**

The Java proxy agent that Anthropic Sandbox Runtime (srt) injects through `JAVA_TOOL_OPTIONS` on macOS and Linux yields to explicit `-D` proxy properties on the JVM command line, which still win. An inherited `JAVA_TOOL_OPTIONS` is preserved, unless it is a denied credential env var. Every JVM prints a `Picked up JAVA_TOOL_OPTIONS: …` line to stderr as a result of the injection. One kind of runtime breaks: a jlink'd runtime built without the `java.instrument` module cannot load agents and refuses to start under the sandbox. For such a tool, unset `JAVA_TOOL_OPTIONS` in the command.